**Why an exported variable vanishes between Claude Code commands**

If Claude runs an `export` with Claude Code's Bash tool and the following command can't see the variable, that is expected behavior.

```bash
# first Bash command
export APP_ENV=test
# second Bash command: APP_ENV is not set
echo "$APP_ENV"
```

To keep variables available for every Bash command, write them in a shell script and point the `CLAUDE_ENV_FILE` environment variable at that script ahead of starting Claude Code. For values determined dynamically, a SessionStart hook can populate `CLAUDE_ENV_FILE` instead.